**My Python script calls `agents.create()` and then `sessions.create()`, and now I have a pile of identical Claude Managed Agents agents. I'd like to keep one file, though.**

Each run of that script makes a new agent, which is the #1 anti-pattern in Managed Agents. An agent is a reusable, versioned config that you create once, while a session is a single run against it. The two calls should never share an unguarded block. One file is fine if creation happens only when no ID has been saved:

```python
if not os.getenv("AGENT_ID"):
    ...  # call agents.create() here and save the ID
```

Store the new ID in the `AGENT_ID` environment variable, and later runs skip creation and pass that ID as `agent` to `sessions.create()`.